# Worked example: reading history edits in a long conversation

A support agent calls the Claude API with Claude Fable 5.1, a model with preserved thinking. Each `thinking` block it returns is bound to the conversation before it, so rewriting sent messages invalidates later blocks. The developer captures a long conversation and runs `prefix_diff.py`, the Python script that compares each request with the next.

**An early pair.** The result is `MISMATCH`, with this attribution line:

```text
messages[2] (user) content[1] (text) removed: {"text":"<reminder>Answer in one sentenc...
```

The line points to the site: the second content block of the user message at index 2. The harness had injected a reminder for one turn and stripped it on the next.

**A later pair.** Another mismatch names whole messages:

```text
messages[1..2] removed (assistant, user)
```

An assistant turn and a user turn that had already been sent are gone from the later request. The developer traces this to the harness's own truncation code.

**A pair after compaction.** Further on, the API's threshold compaction has run, and the script notes that it compared from the compaction block. Messages before the last threshold compaction block are ignored, because the check on `messages` restarts there. Differences in that older stretch therefore do not appear as edits.

**Naming the causes.** Each mismatch verdict includes a `pattern` field, with values in the API's vocabulary such as `system_rerendered`. The developer records these as provisional, since the script only guesses at the pattern. On checking against the live API, one `pattern` disagrees with the API's response header. The report uses the header's answer, because the API is the authority when the two differ.